A tax-calendar startup wants prompt changes for its Claude Managed Agents agents to pass through code review like any other change, with nobody deploying from a personal machine.

`ant apply`, the `ant` CLI command that syncs resource files (version 2.18.0 or later), fits a two-stage CI pipeline:

```sh
# on pull requests: print the plan, change nothing
ant apply --dry-run agents environments

# only on push to the default branch
ant apply --yes agents environments
```

Without a terminal, `ant apply` changes nothing unless `--yes` is passed, and that flag stands for the approval of the person who owns the resources. On the default branch the merge is that approval, so the second command runs nowhere else. After applying, the job commits `claude-lock.json`, the file of resource IDs that lets the next run update the same resources instead of duplicating them.